Claude arrives already shaped into a helpful assistant, which sets it apart from a bare language model. That shaping came from further training after pretraining. A team might wonder whether it can run a similar round of training on Claude with its own data through the Claude API. At present it cannot, since the API does not offer this capability, which is called fine-tuning. The route for exploring it is a conversation with the team's Anthropic contact.